**Can I set `mention_only` once on the Slack workspace so that every Claude Tag channel inherits it?**

No. In the Claude API's beta Claude Tag endpoints, only a Slack channel stores a `reply_mode`, the setting for how Claude takes part in a channel, and no settings level passes one on. On a workspace it is always null. A workspace update that sends a value is refused, and one that sends null changes nothing. Set `mention_only`, where Claude replies only when @-mentioned, on each channel that needs it. A channel that stores no reply mode follows the one chosen in Slack, if one was chosen, and otherwise uses `automatic`.